Starting, stopping, pausing and resuming a cloud recording all use a single method in the Zoom Apps SDK (`@zoom/appssdk`). The choice is made by the `action` value (`'start'`, `'stop'`, `'pause'` or `'resume'`) handed to `cloudRecording`:

```javascript
await zoomSdk.cloudRecording({ action: 'pause' });
```

Letting a particular participant record is a separate task. It needs that person's `participantUUID` and the action `'grant'`, both passed to another Media API, `allowParticipantToRecord`:

```javascript
await zoomSdk.allowParticipantToRecord({ participantUUID: 'uuid', action: 'grant' });
```